**`text` blocks hold the answer in a Claude API response**

`text` blocks are the content blocks from which an application should read Claude's answer. Their position isn't reliable: when a response includes thinking, a `thinking` block comes first, and `content[0]` then lacks a `text` field. Filtering on each block's `type` works whether or not thinking is present. In Python:

```python
answer = "".join(
    block.text for block in response.content if block.type == "text"
)
```